"How long will it really take from my front door, and roughly what will it cost?" A nursing student asks this before a placement interview in another city. She has a tight budget and needs to know where she would have to change along the way.

Rome2Rio, a plugin in the Claude marketplace, says in its listing that it gives door-to-door route options, meaning routes for the whole journey from start point to destination. Each comes with travel times, connections and estimated prices. Those three details match her questions about duration, changes and cost, though the prices are estimates.

Schedules and ticket details carry a condition: the listing says Rome2Rio shows them "when available". The student can ask for the trip from her address to the hospital, and departure times may or may not appear for a given route.